Formatting a Claude Docs doc without a mouse can be done in two ways. Familiar shortcuts apply right in the text, like Cmd+B (Ctrl+B on Windows) for bold, with the outcome announced by a screen reader. The formatting toolbar is the second route: Left and Right arrows step across its buttons, Return or Space activates one, Down arrow expands a drop-down, and Escape or Tab goes back with the selection intact. To reach that toolbar, select text and press Cmd+F6 (Ctrl+F6 on Windows).